For a classroom software demo, a TypeScript developer wants Claude to operate a desktop and is about to write all the plumbing from scratch, starting with the code that handles each click and keystroke request.

Before doing that, the developer should look at the computer toolset class in Anthropic's TypeScript SDK. The Python SDK has one as well. The class targets `computer_toolset_20260801`, the toolset version of the computer use tool, and it is in beta. The recommended way to begin is with the SDK toolsets, either from a partner's integration or from the computer toolset class. Handling the tool calls directly remains an option: the application then runs each `tool_use` block in order in its own environment, returns one `tool_result` block per call, and calls the Messages API again.